**Our internal network uses a public IP range we own. Can Claude Code sign in to a gateway there?**

*We're numbered from a legacy `/8`, so our Claude apps gateway has no private address, and `/login` refuses it.*

Yes, with the `gatewayInternalNetworks` managed setting. It exists for organizations that number their internal network from a public IPv4 block they own, such as a carrier's address space or a legacy `/8`. List your blocks there, and `/login` accepts a gateway inside a listed block when the developer's machine connects from an address inside the same block.

Developer machines need Claude Code v2.1.268 or later; earlier versions ignore the key and apply the private-address rule. The setting doesn't make it safe to expose a gateway to the internet, because a trusted gateway can push settings that run commands on developer machines.